**The `/sandbox` panel in Claude Code**

The `/sandbox` panel has three tabs: Mode, Overrides and Config. The Mode tab lists "Sandbox commands, with auto-allow", "Sandbox commands, with regular permissions" and "No sandbox", with a check mark beside the option in use. Press the down arrow to move into the list, use the arrow keys to reach a mode, and press Enter. Claude Code then prints a confirmation such as:

```
✓ Sandbox enabled with regular bash permissions
```